Dale sells insurance from a two-person office, and his carrier's portal doesn't link to Claude. He assumes a monthly statement check is therefore impossible to set up.

Under the skill authoring reference in Anthropic's Small Business plugin, every skill must work with zero connectors, the links between Claude and a business's tools. The reference calls this a hard design requirement, because this audience has too much tool sprawl for anything else. The fallback is usually one of five things: uploading a CSV or XLSX, pasting the text, forwarding the email, web research, or producing files for the owner to send manually. A skill states its fallback plainly and without apology, as in the reference's example:

```
No connector for your carrier portal. Forward me the monthly statement email
and I'll do the rest — same output, one extra step for you.
```